**Deciding which OAuth scopes Claude asks for**

A developer who wants to choose the scopes in Claude's authorization request for a remote MCP server does it through the `401` response that starts sign-in. By default, with no instruction in that response, Claude asks for whatever the server's protected resource metadata document lists under `scopes_supported`. To take control of the list instead, the server adds a `scope` parameter to the `WWW-Authenticate` header on the `401`. This behavior is the same in claude.ai, Claude Desktop, Claude mobile, Claude Code and Cowork.